**Handling tinysend newsletters from Claude**

Someone who runs newsletters on tinysend and wants to write them, send them and follow them through Claude can look to a plugin built for those three jobs. The developer behind it goes by the name system operator, and the plugin appears on the Claude marketplace under the title Tinysend.